Task 4 (Chart Generation) of the initiating-coverage skill in `anthropics/financial-services` assigns each of its 25 required charts to one of four data origins. Task 1 (Company Research) supplies 9 charts, Task 2 (Financial Model) supplies 8, Task 3 (Valuation) supplies 6, and external market data providers supply the remaining 2. The workflow marks it as important that all three earlier tasks be complete, and that external data be accessible, in order to create the full set of 25.